**A library for consumers of MCP server metadata**

Clients and sub-registries that read Model Context Protocol (MCP) server metadata from the official catalog integrate more easily when a client library exists for its API. Having one or more of these libraries available, whether generated or maintained by hand, is a stated measure of success for the team behind that catalog. The criterion belongs to the charter of the MCP Registry Working Group, which also lists client SDKs for the MCP Registry API as in scope.